**Q: Am I right that matching vendor credits to bills falls under the finance skill in the NetSuite SuiteSkills plugin? And what else is in there for an accountant?**

Yes. Match Vendor Credits to Bills is one of the tasks named for `netsuite-suiteskills-finance`, the skill that the NetSuite SuiteSkills plugin in the Claude marketplace provides for Finance and Accounting work. The same skill's description also includes Expense Close Assistant, Cash and Liquidity, Executive Financial Reporting, Finance Controls Review and Financial Statement Review. An accountant asking about expense close, financial statements or finance controls is therefore in the territory of this one skill, which is among the five that the plugin includes.